**What's the recipe for any beta on Bedrock from Python?** *I'm writing an internal how-to and want one rule instead of a list of special cases.*

With the Anthropic Python SDK's `AnthropicBedrock` client on the `bedrock-runtime` endpoint, call `client.beta.messages.create`, list the beta's name in `betas`, and add that beta's own parameter. The SDK moves the names into the InvokeModel request body. Compaction on demand, which summarizes a conversation, is the template:

```python
from anthropic import AnthropicBedrock

client = AnthropicBedrock(aws_region="us-west-2")

response = client.beta.messages.create(
    model="global.anthropic.claude-opus-4-6-v1",
    max_tokens=16000,
    betas=["compact-2026-09-04"],
    messages=[
        {"role": "user", "content": "List the tables for a library catalog."},
        {"role": "assistant", "content": "Book, Author, and Loan."},
        {"role": "user", "content": "Now propose columns for Loan."},
    ],
    compaction={"type": "summarize"},
)
```

For another beta, replace the `betas` entry and the `compaction` argument. Install with `pip install -U "anthropic[bedrock]<2"`, because Claude Opus 4.6 doesn't support API version `2026-10-21` on Bedrock.